**Dates in the Allotrope Simple Model**

The Allotrope Simple Model (ASM), a JSON-based standard for representing laboratory instrument data, writes dates and times in ISO 8601 format. The example given in the ASM schema overview of the instrument-data-to-allotrope skill, part of Anthropic's bio-research plugin, is `2024-01-15T10:30:00Z`. That overview lists date formats as one of three common issues in converting instrument data to ASM, alongside missing fields and unit variations.